Work items that are not session work require no screening in your code when you service claimed items for a self-hosted Claude Managed Agents environment. The SDK's single-item handler ignores such items and force-stops them. It resolves a missing environment key on its own as well, in a fixed order: the `environment_key` held by the worker comes first, and `ANTHROPIC_ENVIRONMENT_KEY` comes second. Both behaviors belong to `EnvironmentWorker.handle_item()` in the Anthropic SDK.